`client.organization.service_accounts.list` and `client.organization.service_accounts.archive` are Anthropic Python SDK methods for Workload Identity Federation service accounts, the non-human identities that federated tokens act as. The result of `list` can be iterated directly in a `for` loop. The `archive` method takes a `svac_` ID and returns the service account with its `archived_at` field. Both need an `org:admin` token.

```python
client = anthropic.Anthropic()

for service_account in client.organization.service_accounts.list(limit=20):
    print(f"{service_account.id}: {service_account.name}")

archived = client.organization.service_accounts.archive(
    "svac_01ABCDEFabcdef0123456789XY"
)
print(f"archived_at: {archived.archived_at}")
```